**Working out what a 1000×1000 image costs Claude**

Divide 1000 by 28 and round up, which gives 36. Do the same for the other side and multiply: 36 × 36 = 1,296. That total is under the 1,568-token budget of standard-resolution-tier Claude models and under the 4,784-token budget of high-resolution-tier models, so the token check does not force a resize on either. The general expression is `⌈width / 28⌉ × ⌈height / 28⌉`, and the quantity it yields is the image's visual token cost.